Real estate agents, lenders and other parties to a closing have a place to work with their title company, and that place is called Qualia Connect, according to its plugin listing in the Claude marketplace. "Your closings, in conversation" is the tagline that appears beneath the name on that listing, which presents a plugin for people who hold a Connect account.